Forty ticket titles in a row make a poor agenda, and that is what data engineering lead Samir fears he'll get when he asks Claude Cowork to summarize the sprint. His team has half an hour and wants to talk about what went wrong.

Two prompting habits address this. The first is asking for the reason behind each item. A retro is about why, and asking for reasons forces synthesis rather than a list. The second is setting a length limit, since a length budget prevents the exhaustive list and surfaces what is worth talking about.

Samir writes both into his Cowork prompt. He asks for a sprint retro covering "shipped, slipped with reasons, themes worth discussing" and ends with "Keep each section to what's discussable in a 30-minute meeting."